Adding `ecdh-sha2-nistp521` to `KexAlgorithms` in `sshd_config` is one remedy for an old SSH server after Claude Desktop v20.24353.0, and updating the server is the other. DSA keys need replacing as well. These steps follow from removals made on 2027-01-05: OpenSSH dropped `diffie-hellman-*` key exchanges on third-party deployments that lack the Enterprise Admin Console, and both those exchanges and DSA keys were taken out of the app's built-in SSH client.